**Showing and filling a pane from a Claude Code mod**

Putting content in a pane (a mod's sidebar or framed region in Claude Code) takes two pieces of JavaScript tied together by one identifier. The drawing piece is a `ui.render` hook filtered on `{ component: 'Pane' }`. Because other mods' panes match that filter too, the hook compares `e.requestId` with the mod's identifier and returns `next(e)` when they differ. The other piece makes the pane appear, and it is where the mod supplies the `id` it picked: `$.ui.open({ id: 'hello-tabs' })`.